Before a Claude Tag Slack channel has stored its own choice of how Claude participates, a two-step fallback applies: the mode picked in Slack comes first, and `automatic` is used when nothing was picked there. Once the channel does store a mode, it can be switched to another one, but clearing it is not possible. In Anthropic's public beta Terraform provider, the unstored state appears on `anthropic_beta_claude_tag_slack_channel` as a null `settings.reply_mode`.

```hcl
locals {
  # null until the channel stores a reply mode
  stored_mode = data.anthropic_beta_claude_tag_slack_channel.example.settings.reply_mode
}
```